An administrator's choice of a named OpenSSH client for Claude Desktop's SSH remote sessions on Windows gets canceled when the organization's bootstrap server sends a response with no path for that client. Setting the values in the registry alone isn't enough where a bootstrap server is in use. To keep the named client, such as the `ssh.exe` of Git for Windows, the server's response to Windows devices has to contain two keys: `sshTransport` and `sshClientPath`.